**Two coworkers, two different lists**

During a call, Rafael from legal tells Nadia from marketing to add a plugin he sees in Claude's catalog. She searches and can't find it, though both belong to the same company on an Enterprise plan.

Nothing is broken. A Claude plugin is a package of skills, connectors and sub-agents, and on Enterprise plans an admin may customize which plugins are available to each group. The plugins one person sees in the catalog may therefore differ from what colleagues in other groups see. Here the admin made the plugin available to the legal group and not to marketing.

Plugins assigned to a group appear in chat, Cowork and Claude Code sessions signed in with the same Claude account, so Rafael sees his group's plugins in all three places.